# Quarterly reporting in MCP working groups

The Model Context Protocol (MCP) project asks its working groups, the groups that build concrete solutions and take binding decisions within their scope, to report four times a year. The updates fall at the end of January, the end of April, the end of July and the end of October. An update takes the form of a document, and its home is the working group's own category in GitHub Discussions rather than the group's Discord channel, which serves quick questions and coordination.

Five subjects make up the update:

- **Progress against deliverables**, meaning how far the group has come on what it set out to produce.
- **Blocked items and escalations.** An escalation is a matter taken to the Core Maintainers, for example after a formal vote fails to resolve it.
- **Membership changes.**
- **Upcoming priorities.**
- **Resource needs.**

Core Maintainers may take a posted update up at their meeting. That discussion is an option open to them, not something every update receives, and the working group posts its document either way.

Interest groups, which identify and discuss problems and whose output is non-binding, stand outside this schedule. MCP sets no reporting requirement for them. What an interest group should do is keep two records up to date: its charter and its member list. A Facilitator running an interest group therefore has no January, April, July or October document to write, while a Lead whose group is a working group should expect one to be due on each of those four dates.